A junior associate named Devon has been told that the firm's Claude Cowork setup can prepare him for client reviews, but nobody showed him what to type. He wonders whether there is a special command to memorize.

There is a command, and ordinary phrasing works too. The `pre-meeting` skill in Anthropic's Claude for Financial Advisors plugin, which builds a review prep document, lists these triggers:

- "pre meeting"
- "/pre-meeting"
- "prep for [client]"
- "quarterly review prep"
- "get me ready for my meeting with [client]"
- "client meeting tomorrow"

In the two phrases with `[client]`, Devon puts in the client's name, as in "prep for the Harringtons". The skill needs a household name or email address and the review timeframe, so a bare trigger such as "client meeting tomorrow" leads Claude to ask for both before it does anything else.